**Code review: a WorktreeCreate command hook for Claude Code**

This script was submitted as a `type: "command"` WorktreeCreate hook, meant to give Claude Code an SVN working copy in place of a git worktree:

```bash
DIR="$HOME/project/../worktrees/scratch"
svn checkout https://svn.example.com/repo/trunk "$DIR"
echo "$DIR"
echo "done"
```

**The last line is wrong.** Claude Code treats the last non-empty line of stdout as the worktree path, which here is `done`. Text printed earlier is less of a risk: ANSI escape codes are stripped before the line is read, and shell startup banners ahead of the final `echo` are ignored. Even so, all other output, including the checkout's, belongs on stderr.

**The path would be refused.** An absolute path with `.` or `..` segments is rejected, and the error names the offending component. The same applies to a path that crosses a symlink below the repository root, because a symlink committed to the repository could redirect the worktree outside it. The hook needs to return a normalized path.

**The directory is hard-coded.** The JSON on stdin includes `name`, a slug for the new worktree that is either user-specified (`feature-auth`) or auto-generated (`bold-oak-a3f2`). Build the directory from it.

The revised command for the `hooks.WorktreeCreate` entry:

```bash
bash -c 'NAME=$(jq -r .name); DIR="$HOME/.claude/worktrees/$NAME"; svn checkout https://svn.example.com/repo/trunk "$DIR" >&2 && echo "$DIR"'
```

It reads `name`, routes the checkout text to stderr, and prints the path only after a successful checkout.